# Decision guide: authenticating Claude Code sessions to internal services

**Should the sessions be self-hosted?** Choose a self-hosted environment when Claude Code cloud sessions need to run on infrastructure you operate and call services inside your network directly. Two conditions apply. The organization must be on a Team or Enterprise plan, where the feature is in public beta, and an Owner must switch on **Allow self-hosted environments** at claude.ai/admin-settings/cloud-environments, the **Cloud environments** admin page.

**How should a session identify itself?** Use the signed JWT in `CLAUDE_CODE_SESSION_ACCESS_TOKEN` as a bearer credential. A script that Claude runs attaches it to a request with this header option:

```bash
curl -H "Authorization: Bearer $CLAUDE_CODE_SESSION_ACCESS_TOKEN"
```

This works for runners registered directly. Behind a self-hosted Agent Proxy, the default token is valid only through the proxy and your services cannot verify it.

**Where should verification happen?** It depends on where the verifying code runs.

| Your code is | Use |
| --- | --- |
| A service on your network | Cryptographic verification against the keys Anthropic publishes |
| A wrapper script inside the session | The decoder built into the runner binary, as an alternative |

A network service downloads the published keys, confirms the signature, and then reads the token's claims to settle what access the request gets.

**How much access should the request get?** Limit any credential derived from the token to the actions a single coding session should perform. Granting everything the session's creator is allowed to do is too broad, because the token is readable by every process in the session, including tools and MCP servers, and any of them can present it.